**What a `create` call contains**

The `create` command in Claude's text editor tool (`str_replace_based_edit_tool`, Claude Messages API) asks for a new file with given content. It has three parameters: `command`, which must be `create`; `path`, the place where the new file should be created; and `file_text`, the content to write into it. A unit test file for `primes.py` is one use:

```json
{
  "command": "create",
  "path": "test_primes.py",
  "file_text": "import unittest\nimport primes\n\nclass TestPrimes(unittest.TestCase):\n    def test_is_prime(self):\n        self.assertTrue(primes.is_prime(2))\n"
}
```